**Checking for an empty `match.condition` in Go**

*Porting a Claude Tag audit script from Python to Go. Python tests the condition against `None`. What do I compare with in Go?*

Compare `Match.Condition` with the empty string, `""`. On a domain entry in the Claude Tag API (beta, Claude Enterprise organizations only), `match.condition` is a string holding an extra condition on the request, written in Common Expression Language (CEL). When an entry has no such condition, the JSON value is `null`, and the SDKs represent that differently: `None` in Python and Rust, `nil` in Ruby, `Optional.empty()` in Java, and `""` in Go.

Your audit script can report the condition but can't write one, because the API has no way to set this field. It appears only in responses.